A claude.ai artifact newly published from a Claude Design project starts out, by default, visible to its publisher alone. To tell whether a given publish left the artifact open to anyone with the link, read the matching `design_project_artifact_published` entry from the Claude Compliance API (`GET /v1/compliance/activities`). A value of true means publicly viewable after that call, and false means it is not. The field holding this value is `is_public`, which is optional and may be null.